A Claude Managed Agents (beta) cloud environment grants network access by host, not by operation. Once a host is allowed, the sandbox can send it any request, and that includes uploads such as `git push` and package publishing, using whichever credential the command supplies. Go's module services, such as `proxy.golang.org`, are the exception under `limited` networking, because they accept only some `GET` and `HEAD` requests.